# Pre-Release Checklist for a Multilingual Travel App on Claude

This checklist is for a trip-planning app that calls the Claude Messages API and serves travelers in several languages. It applies to any Claude model, including Claude Opus 5.6.

- [ ] **The system prompt names the reply language.** With no instruction, Claude works out the response language from the conversation. A production app should state it explicitly. The system prompt, the standing instruction sent in the `system` parameter, is the most reliable location because it stays in force on every turn.
- [ ] **The traveler's language setting reaches that prompt.** When someone picks a language in the app, the code interpolates the choice into the system prompt. It does not count on Claude to deduce the language from whatever the traveler typed.
- [ ] **Translation features name two languages.** A prompt for a fixed pair gives both source and target, for example `Translate the user's message from German to Korean. Respond with only the translation.`
- [ ] **Text arrives in its own writing system.** Transliteration means spelling one language in another's alphabet, such as Arabic in Latin letters. Native script gives optimal results, so the input pipeline should preserve it.
- [ ] **Regional expectations have been considered.** A correct translation may still miss its audience, since communicating well often takes cultural and regional awareness.
- [ ] **Each launch language has been tested.** Claude handles input and output in most world languages that use standard Unicode characters, but quality varies. Widely spoken languages are particularly strong, and languages with fewer digital resources keep meaningful capability. Anthropic's benchmark table covers only some of the languages Claude can handle, so the team should test every language the app will offer.